Fast mode, which generates output tokens significantly faster at premium pricing, became available for Claude Opus 4.8 on May 28, 2026. Its status was research preview, and the Claude API was the only platform that offered it. A related change took effect in Claude Code that day: users on the Max plan began defaulting to fast mode on Claude Opus 4.8.